**Which Outlook emails can Claude use when it works across apps?**

*I assumed that once Claude for Outlook was linked to Excel, Claude could gather figures from every vendor email I got this month. Is that right?*

That assumption goes too far. In a cross-app task, where the Claude for M365 add-ins let Claude read in one Microsoft 365 app and make changes in another, Claude's reach in Outlook is the email or event that is currently open. It can read from and write to that item only. To move figures from a vendor thread into your Excel model, open that email in Outlook and keep the workbook open in Excel. The feature is available on Pro, Max, Team, and Enterprise plans with direct Claude account sign-in.